A sheet music transposition service stores each arranger's score with the Claude API and fetches it back from a script that its agent runs. The agent is built on Claude Managed Agents (beta, header `managed-agents-2026-04-01`), and the script runs in a cloud sandbox whose networking is `limited`, meaning restricted. The download comes back with status 404, so the developer uploads the score again, and the upload returns 404 too.

Neither response proves that the file is gone. When a file upload or download from a `limited` sandbox is rejected, the 404 message names no cause, so it can pass for a missing file. The developer should find out which organization owns the API key that the script uses. If the key belongs to another organization, the fix is to make the upload or download from outside the sandbox.